**Four small syntax traps when handling Claude API failures in PHP**

Each trap below is a near miss: code for the Anthropic PHP SDK that resembles the correct form and differs in one detail.

**Trap 1: a bare string for `fallbacks`.** The server-side refusal fallback parameter, which names a model to take over a refused Claude Fable 5.2 request, is a list of arrays with a `'model'` key in each. The correct value is `[['model' => 'claude-opus-4-8']]`, with two levels of brackets.

**Trap 2: the non-beta method.** That parameter is in beta. It is sent through `$client->beta->messages->create()` next to a `betas` argument:

```php
$message = $client->beta->messages->create(
    model: 'claude-fable-5-2',
    maxTokens: 16000,
    messages: [['role' => 'user', 'content' => 'Outline this chapter']],
    fallbacks: [['model' => 'claude-opus-4-8']],
    betas: ['server-side-fallback-2026-07-01'],
);
```

**Trap 3: a model ID copied between providers.** On providers that lack server-side fallback, `RefusalFallbackMiddleware` lets the SDK retry refused `->beta->messages` calls. It takes the same list-of-arrays shape, and the `'model'` entry has to be the ID used by the provider behind that client. The middleware is not an option on `MantleClient` or `Foundry\Client`, where the developer writes the retry.

**Trap 4: treating the error type as a plain string.** When a call fails, `APIStatusException` offers a `->type` property for classification, and the string sits one step further in, at `->value`:

```php
} catch (\Anthropic\Core\Exceptions\APIStatusException $e) {
    $kind = $e->type?->value;
}
```

The `?->` operator is nullsafe, so `$kind` becomes null when no type is present. Otherwise it holds a string such as `"overloaded_error"` or `"rate_limit_error"`. More types exist than these two, so a comparison on `$kind` needs a default branch.